# Detach, drain, revoke: the three phases of leaving EFS customer-owned storage

Enterprise Frontier Safeguards (EFS), which is in beta, lets a Claude Platform workspace send its Sealed Safety Data to a bucket that your organization owns. Withdrawing an Amazon S3 bucket from that role in the Claude Console happens in three phases, always in the same order.

**Detach.** The first phase happens workspace by workspace. On each workspace's Data retention page, pick a card that isn't **Enterprise Frontier Safeguards** and save. This does more than redirect storage: once a workspace no longer sends Sealed Safety Data to your bucket, it is out of EFS. If the card you pick is **Anthropic managed**, Anthropic Human Review comes back on by default.

**Drain.** When the last workspace has let go of the bucket, its entry under **Storage destinations** changes to **Draining**, meaning that a workspace once used it and none does now. The bucket and Anthropic's access to it both have to stay in place throughout this phase. The status doesn't expire by itself, so to move forward you delete the storage destination. Claude Platform on AWS is the exception. There the bucket goes on showing **Draining**, so plan to keep the bucket and the access.

**Revoke.** Anthropic reaches an S3 bucket through IAM roles, so revoking access means removing those roles. Use the same tool that created them, whether CloudFormation, Terraform or your own tooling. In the last case you simply delete the roles belonging to that bucket. This phase can start only when one of two things is true: the delete of the storage destination has finished, or your Anthropic account team has told you to go ahead.